The judge model in the end-to-end evaluation of the Claude Cookbook guide "Retrieval augmented generation" (published July 2, 2024) marks an answer incorrect when a critical component of the reference is missing. In the recorded run, judged by Claude 3.5 Sonnet, one reference named three key metrics: accuracy, cost and speed. The generated answer covered accuracy and speed and added F1 score, consistency, structure and bias/fairness. It mentioned "overall cost" only briefly at the end, not as a main criterion, so it failed.